`message.usage.output_tokens` on a result message in the TypeScript Claude Agent SDK is the main loop's output count for that result's turn alone. It excludes subagents and is not a running total. Since one `query()` call can emit several results, the call's main-loop output is the sum over every message whose `type` is `"result"`. On some error results, such as `error_max_budget_usd` or a crash, `usage` reports less than was spent.

```typescript
let resultOutputTokens = 0;

for await (const message of query({ prompt: "Summarize this project" })) {
  if (message.type === "result") {
    resultOutputTokens += message.usage.output_tokens;
  }
}
```